The `deployment.*` webhook events in Claude Managed Agents (beta) report changes to a scheduled deployment itself, meaning the object that runs an agent on a cron schedule. They cover six changes: created, updated, paused, unpaused, archived and deleted. Their counterpart, `deployment_run.*`, reports the outcome of each scheduled run as started, succeeded or failed. Together they let a backend react without polling. One exception applies: a manual run, started on demand outside the schedule, produces no `deployment_run.*` webhook event.